To smoke-test a storefront, Mei scripts a prompt in which Claude launches the dev server and checks a few pages. More than ten minutes later the script still hasn't returned, although she had heard of a 10-minute limit.

That limit does not apply in her case. In Claude Code's non-interactive mode, `claude -p`, a background command started by the main conversation, such as a dev server or a watch build, holds the run open until the command exits or reaches its time limit. While the command runs, the 10-minute cap on waiting for background work doesn't end the wait.

When the command does exit or hit its time limit, Claude takes one more turn with the outcome. Mei's script therefore returns after the server process has ended and Claude has responded to the result.